**`plannedStarts`, `droppedSlots` and `achievedRate` in the MCP Inspector**

`plannedStarts`, `droppedSlots` and `achievedRate` are MCP Inspector load-test summary fields that appear only when the run uses `--load-rate`, the flag capping how many calls start per second. With that flag, starts follow an even `1/rate` grid. If every worker is busy when a slot comes up, the slot is dropped and never made up, so no burst follows a stall. Rates in the high hundreds per second and above are met only approximately.

```bash
mcp-inspector --cli <server> --method tools/call --tool-name search \
  --tool-arg query=mcp --load --load-requests 500 --load-rate 50
```